**Worked example: reading a workspace's Claude Tag instructions in Python**

An administrator at a Claude Enterprise organization wants to see the instructions saved for a Slack workspace. The tool is the Claude Tag API, which is in beta.

The administrator knows the workspace's Slack ID, but Get Slack Workspace takes the API's own ID, which begins with `slws_`. The first move is a lookup: List Slack Workspaces filtered by `slack_workspace_id`. Other SDKs spell that parameter `slackWorkspaceId` (Java), `slackWorkspaceID` (PHP) or `SlackWorkspaceID` (C# and Go). Suppose the list returns `slws_011CZkZnWa7xPc3uJfZe5LgT`. The Python SDK then fetches the workspace:

```python
client = anthropic.Anthropic()

workspace = client.beta.organization.claude_tag.slack_workspaces.retrieve(
    "slws_011CZkZnWa7xPc3uJfZe5LgT"
)

print(workspace.settings.instructions)
```

The returned object has the same fields as a channel object: IDs, settings with their sources, and the setup and last-change times. Two details tell them apart. A workspace's JSON has `type` set to `slack_workspace`, with only `workspace_id` inside `slack`. A channel's JSON has `type` set to `slack_channel`, and its `slack` field adds `channel_id`.

Next, the administrator wants to change one setting on a channel in this workspace that already has a Claude Tag settings record. A Set Up Slack Channel request can do that. Sent for a channel that is already set up, it applies the settings in the request, keeps the rest unchanged, and returns the channel. The status is `200`, which is also what a first-time setup returns, so a script should not log that status as "channel created."